Viewing the trace of a session in Claude Managed Agents (beta `managed-agents-2026-04-01`) requires knowing two values. One is the session ID that `POST /v1/sessions` returned, for example `sesn_abc123`. The other depends on the API key: the word `default` if the key is in the Default workspace, and the workspace ID otherwise. For a key in the Default workspace, the two combine into the trace URL `https://platform.claude.com/workspaces/default/agents/sessions/sesn_abc123`.